**How much srt queues for a client that stops reading**

About 1 MiB per client and 256 MiB across all tunnels combined are the points at which the proxy of Anthropic Sandbox Runtime (srt) makes a response wait for a client that has stopped reading. Reaching either amount of queued data is enough. The choice of runtime makes no difference here, since Node and Bun both honour these bounds on responses. They apply to tunnels handled with `tlsTerminate`, srt's TLS termination setting.